**`claude_apps_tagged_request_count`**

`claude_apps_tagged_request_count` counts a user's requests to Claude models that ran under a tag, across all products. It appears in `GET /v1/organizations/analytics/users` (Claude Enterprise plan, `read:analytics` scope). A request in a project counts if the project has a tag; any other request counts if its chat or session has one. A recent day's count can still grow. The field is null if tags aren't available to the organization, the date range is over 31 days, rows are grouped, the request filters by `rbac_group_id` or `project_id`, or the counts can't be read.